An analytics team archives Claude's streamed output in a message queue, but the queue accepts only JSON payloads. The developer worries that dropping the `event:` lines will leave consumers unable to tell one kind of payload from another, and starts writing a wrapper to re-add labels.

The wrapper is unnecessary. In a Claude Messages API stream, every server-sent event (SSE) has two parts: a named event type, such as `event: message_stop`, and associated JSON data. The data includes a `type` field that matches the SSE event name:

```sse
event: content_block_delta
data: {"type": "content_block_delta","index": 0,"delta": {"type": "text_delta", "text": "ello frien"}}
```

Here `content_block_delta` appears on the `event:` line and again as the top-level `type`. Queue consumers can branch on that field alone. The nested `delta.type` is a separate value that describes the kind of update.